**Aren't `/recap` and `/compact` basically the same thing in Claude Code? Both summarize my session.**

Both produce summaries, but they treat your history differently. `/recap` writes a summary meant for you to read in the terminal and adds it to the end as command output. Your messages remain in place, so the cached prefix (the start of the request that the API has already processed) is preserved. `/compact` swaps your message history for a summary, which invalidates the conversation layer of the prompt cache. If you only want to see a summary of the session, `/recap` gives you that without a cache rebuild.